Lena leads a small infrastructure team and would prefer that model requests from their Claude apps gateway stop travelling over the public route. She also wonders whether the containers could then do without internet access.

By default, the gateway's AWS Terraform module (`examples/gateway/aws/terraform` in anthropics/claude-code) sends all task egress, Bedrock calls included, through the NAT gateway. To keep Bedrock traffic off the public path, Lena creates a `bedrock-runtime` interface VPC endpoint and points the upstream's `base_url` at it. The upstream is the Bedrock entry in the gateway config, and `../gateway.yaml.example` is the file to consult. Since `gateway.yaml` is baked into the image, the edit needs a rebuild under a new tag and an `image_tag` bump.

Internet access has to stay, because the identity provider (IdP) still needs internet egress.